**Odd one: our first Claude Opus 5.6 call on Bedrock just worked, and nobody touched retention settings for it. Does that mean nothing is being kept?**

A successful call doesn't show that. Unless Anthropic or AWS has confirmed your account for zero data retention, Claude Opus 5.6 runs on Amazon Bedrock only in a mode that retains prompts and responses. Someone may have turned retention on earlier, for example to use Claude Fable. That setting applies across your AWS account in each region where it was set, so Claude Opus 5.6 prompts and responses are retained under it as well. A project can also carry its own setting, so check both levels.